**Unrecognized profile keys in Claude Desktop on macOS**

On macOS, a profile key that the installed Claude Desktop version doesn't recognize is invisible to the app, which keeps its settings. The profile itself is not without effect, though. Like any Claude Desktop profile or policy, it still changes behaviors on the device; for example, an unset `remoteFileDownloads` then means `limited` for file downloads from an SSH host. The general advice to update a device before adding a key its version doesn't recognize still applies.